**Q: First time reviewing skill test results here. What will I actually see on the "Outputs" tab of the skill-creator viewer?**

It shows one test case at a time. In the eval viewer of the skill-creator skill, from Anthropic's claude-plugins-official repository, the tab displays the Prompt, which is the task that was given, and the Output, which is the files the skill produced, rendered inline where possible. If grading was run, a collapsed Formal Grades area lists pass/fail for each assertion, the checks applied to the output. A Feedback textbox auto-saves as you type. From iteration 2 on, two items are added: Previous Output, collapsed, with the last iteration's output, and Previous Feedback, your earlier comments, shown below the textbox.